**A tool result is an event**

Claude Managed Agents receives the output of a custom tool as an event sent to the session. Sending one is appropriate only after the call's `evaluated_permission` has been checked, since an `ask` needs confirmation before the tool runs and a `deny` is neither run nor answered. In the beta Anthropic Go SDK, the event is the `OfUserCustomToolResult` variant of `anthropic.BetaManagedAgentsEventParamsUnion`, delivered by `client.Beta.Sessions.Events.Send`.

```go
result := anthropic.BetaManagedAgentsEventParamsUnion{
    OfUserCustomToolResult: &anthropic.BetaManagedAgentsUserCustomToolResultEventParams{
        CustomToolUseID: "sevt_abc123",
        Content: []anthropic.BetaManagedAgentsUserCustomToolResultEventParamsContentUnion{{
            OfText: &anthropic.BetaManagedAgentsTextBlockParam{Text: "All 42 tests passed."},
        }},
    },
}
_, err = client.Beta.Sessions.Events.Send(ctx, session.ID, anthropic.BetaSessionEventSendParams{
    Events: []anthropic.BetaManagedAgentsEventParamsUnion{result},
})
if err != nil {
    panic(err)
}
```